**The "user" and "assistant" roles in MCP sampling**

"user" and "assistant" are the two message roles in Model Context Protocol (MCP) sampling, a design meant to work across LLM provider APIs such as Claude, OpenAI and Gemini. Tool use requests travel in `CreateMessageResult` with the "assistant" role. Tool results go back in messages with the "user" role, and those messages cannot contain other kinds of content. Sampling lets a server request a completion through the client and is deprecated as of protocol version 2026-07-28. New implementations SHOULD NOT adopt it, and existing ones SHOULD migrate to direct LLM provider API integration.